`/scim2/Groups/{groupId}` is the Zoom SCIM2 API path for a single group, with `{groupId}` as the placeholder for the group's ID. The Zoom Plugin's SCIM2 reference in Anthropic's knowledge-work-plugins repository lists three HTTP methods for it: GET gets the group, PATCH updates it and DELETE deletes it. The last column below gives each operation's identifier, its operation ID:

```
GET     /scim2/Groups/{groupId}   Get a group      groupSCIM2Get
PATCH   /scim2/Groups/{groupId}   Update a group   groupSCIM2Update
DELETE  /scim2/Groups/{groupId}   Delete a group   groupSCIM2Delete
```